A platform engineer at a manufacturing company keeps a list of Claude features that are cleared for the production rollout. The engineering team's rule is simple: nothing labeled beta goes on the list. Months ago she parked one feature, inference hooks, in a "wait" column for that reason, and she is now refreshing the list.

That entry can move. Inference hooks have been out of beta for Claude Enterprise organizations since October 20, 2026. Her company has a Claude Enterprise organization, so the beta label no longer blocks the feature under her team's rule.

When she updates the list, the entry should record both the date and the condition: the change in status is for Claude Enterprise organizations.